The only marketer at a regional gym franchise makes promotional visuals in one tool, posts them from another, and checks the results in a third. He already uses Claude and wonders whether something in the Claude marketplace covers the whole chain.

The Orshot connector is listed there for that purpose. Its listing describes it this way: "Automate Videos, PDFs and Images from templates for marketing, post to social platforms, and track and grow engagement". That covers three jobs: producing marketing assets from templates, putting them on social platforms, and following how audiences engage.

Orshot itself is an API that generates images, PDFs and video from templates, and the connector lets Claude work across a user's template workflow. To try it, he selects "Add to Claude" on the Orshot listing and authorizes with his Orshot account.